**Our team has its own way of doing things, and Claude feels too generic for it. Is there a Claude feature meant for turning it into a domain specialist?**

Yes, Agent Skills are designed for this. A Skill is a reusable, filesystem-based resource, meaning that it exists as files Claude can read. Its purpose is to give Claude domain-specific expertise in three forms: workflows, context and best practices.

Supplying that expertise is what turns a general-purpose agent into a specialist. For your team, you would write down the steps you follow, the background Claude needs and the practices you prefer, then package them as a Skill. Because the Skill is reusable, the same expertise serves many requests.